**Q: I assumed the GetYourGuide plugin for Claude exposes separate tools for itineraries, search and booking. Right?**

No, that isn't what its page in the Claude marketplace shows. Under the "Tools" heading, the GetYourGuide listing names exactly one tool:

```
search_activities
```

The mix-up is easy to make, because the plugin's tagline is "Book Tours & Activities" and GetYourGuide's description talks about building an itinerary, finding inspiration and flexible booking options. Those phrases come from the descriptive text, though. No itinerary tool or booking tool appears in the tool list, where `search_activities` is the single entry.